# Briefing for a Pilot Lead: Judging Whether a Legal Claude Pilot Is Working

This briefing summarizes advice from the adoption roadmap in Anthropic's guide "Claude for the legal industry." Champions are the lawyers who run the pilot.

**First impressions.** Anthropic recommends that champions use pre-configured plugins so that the first session delivers value. A lawyer who opens Claude Cowork, Anthropic's desktop application, without knowing what to do or what outcome to aim for is unlikely to open it again. One who types `/nda-triage` and receives a clean redline in ninety seconds is more likely to come back.

**Measurement.** In Phase 2, champions run real workflows on real matter data, and success is measured against pre-defined criteria. Time saved is a common metric: the team's cycle time on the pilot job before Claude and after. A second is how often a lawyer keeps Claude's draft with no meaningful rewrite. The roadmap says the two together help assess whether the pilot is working.

**A behavioral signal.** Champions who begin building their own skills are another strong indicator. In the roadmap's example, a privacy counsel converts her manual DPIA (data protection impact assessment) workflow into a skill containing the firm's template and approval flow, and colleagues can use it at once.

**Cadence.** Weekly check-ins with pilot teams bring edge cases to light fast, such as citation hallucination or jurisdiction-specific variations, while they are fresh.

**Expected progression.** The roadmap's summary table has the foundation phase, with its 2–3 champion teams and 1–2 connected core systems, yielding first "this saved me an hour" moments. The pilot phase, which includes demos to adjacent practice groups, should bring measurable time savings and pull from other teams. At scale, "how do I do this" support tickets should decline.